# What a JSON output schema costs: tokens, time, and cache

JSON outputs are the part of structured outputs on the Claude API that fixes the format of Claude's response. A developer supplies a schema in `output_config.format`, and the reply arrives as JSON shaped by it. The feature has four side effects that belong in any cost or performance estimate.

The first is input tokens. Claude is automatically given an extra system prompt that explains the output format. The developer does not write this prompt, yet it nudges the input token count up slightly, and it costs tokens the way any other system prompt does. A request with a schema therefore counts somewhat more input than its messages alone would suggest.

The second is time. A compilation step happens ahead of generation: the API compiles the JSON output schema, and only then does Claude run. When the schema is large, that step can show up as added latency.

The third concerns prompt caching. A change to `output_config.format` invalidates any prompt cache for that conversation thread. An application that extracts contact fields on one turn and switches to a report schema on the next gives up the thread's cache at the switch.

The fourth is billing for an unsuccessful result. Claude is rarely unable to match the schema, but such a request might still be billed. A cost model should not treat schema mismatches as free.

Of these four, latency and caching are most directly shaped by design choices. The size of the schema bears on compile latency, and the decision to keep or change the format within a thread determines whether the format itself causes a cache invalidation.